**Looking for attestations that the security posture response hides**

Someone can attest to a security control and still find no trace of it in that control's `attestation` field from the Claude Compliance API security posture endpoint. The endpoint is selective. On a manual control, it displays attestations valued Completed or Accepted risk. On an automatic control, every attestation it displays is an accepted risk. Anything else comes back as `null`, the same value used when nobody has attested. Attestations of those hidden kinds are recorded elsewhere in the Compliance API, in the Activity Feed.